# Alert specification: stalled writes to an EFS bucket on Amazon S3

**Scope.** This alert covers a workspace whose Sealed Safety Data goes to a customer-owned Amazon S3 bucket under Enterprise Frontier Safeguards (EFS), which is in beta.

**Condition.** The alert fires when the workspace is sending requests and no new objects appear under `slab/` or `safeguards-data/slab/`.

**Signals rejected as the trigger:**

- *Request success.* Requests continue through a grace period of up to 24 hours while Anthropic can't write to the bucket, so normal traffic proves nothing about storage.
- *Failure email.* Anthropic usually sends one when a check fails, but the team shouldn't wait for it.
- *Bucket status alone.* An inconclusive daily check leaves the status unchanged even if the bucket has stopped working.

**Known benign case.** If the storage destination was selected for the workspace in the last few hours and nothing has arrived under either prefix, the change might not have taken effect. The responder checks that first.

**Severity: page someone.** No fallback copy is being made. Anthropic retries its writes for a limited time and doesn't send the data to Anthropic-managed storage in the meantime.

**Deadlines to print in the alert text:**

1. More than about an hour without writes: tell the Anthropic account team at once.
2. End of the grace period, 24 hours at most: Anthropic might start refusing requests to the workspace.
3. About 72 hours after Sealed Safety Data was sent, on Claude Platform: Anthropic deletes whatever it hasn't recovered.

**Platform variant.** For Claude Platform on AWS, the third deadline can be shorter. The alert text there drops the one-hour wait and tells the responder to report the failure to the account team as soon as it is noticed.